**Minimal working call for streamed, summarized thinking**

*Hi! I keep second-guessing how the arguments nest. Could someone post a full Anthropic Python SDK request that streams a reply and includes a summary of the reasoning?*

Create the client, then open `client.messages.stream` as a context manager, with `thinking` passed beside `model`, `max_tokens` and `messages`:

```python
client = anthropic.Anthropic()

with client.messages.stream(
    model="claude-opus-5-6",
    max_tokens=20000,
    thinking={"type": "adaptive", "display": "summarized"},
    messages=[
        {
            "role": "user",
            "content": "Plan a no-downtime move of a 2 TB orders table.",
        }
    ],
) as stream:
    for event in stream:
        print(event.type)
```

Adaptive thinking lets Claude choose whether to think, so a thinking block is not guaranteed. The `"summarized"` display setting requests the reasoning summary. On Claude Opus 5.6, that summary arrives after the reasoning ends, which means a pause before any summary text appears.